**`values.create` takes an ID, `tags.update` takes a name**

`project_tag_keys.values.create` and `projects.tags.update`, two Python SDK methods in the beta Admin API for Claude Enterprise project tags, refer to a tag key differently. A tag key is a reporting category for claude.ai projects. The first method wants the key's ID, and the second wants the key's name inside its `tags` map.

```python
import anthropic

client = anthropic.Anthropic()

client.beta.organization.apps.project_tag_keys.values.create(
    "tkey_011CApj74oBi3YEPAowfXi4W",  # ID
    value="CC-4410",
)

client.beta.organization.apps.projects.tags.update(
    "claude_proj_01KGp4eZNug9ri4kE35RSppq",
    tags={"cost_code": "CC-4410"},  # name
)
```